# Briefing for a manager: what we depend on in the Access Transparency log

**What it is.** Once Access Transparency is enabled, Anthropic keeps an append-only, signed log of our Access Transparency events. The log is in beta. Signed checkpoints commit to its full history.

**Whether we have to act.** Verification is our choice, and the log is maintained either way. We can also let an auditor verify a sample of events we hand over. That requires an API key with the Activity Feed scope.

**Whether we are tied to the proof endpoints.** We are not. Those endpoints are a convenience, and hash tiles are the main interface. A tlog-tiles client with ECDSA note key support can work out inclusion and consistency proofs locally. The engineering cost for a generic client is a thin wrapper that sends the `x-api-key` and `anthropic-version` headers, plus `organization_id` if we use a parent-organization key.

**What a signing key change costs us.** Planned rotations are announced, with the switch date, in the published key fingerprints 30 or more days in advance. Our saved checkpoints still work as starting points, and archived ones still verify because old keys stay in the verifier key set. If we pin fingerprints in our own verifier, the new fingerprint and date must be added before the switch. If we hold the key set locally, the verifier refetches it when an unfamiliar key hash appears. To cover earlier entries, we verify a single checkpoint under the new key and a consistency proof to it from our saved checkpoint.

**What happens if we leave.** Stopping Access Transparency removes nothing. We can read and verify the log at the same endpoints, and enabling it again continues that log, with consistency proofs spanning the interval.